The Description Chain is a method taught in the Claude Academy course AI Fluency for Builders. It translates a messy user need into a precise instruction that AI can act on. Learners follow it in the module "The 4D framework for builders," which applies Delegation and Description, two of the framework's four competencies, to real builder tasks.